Tomás has spent a week getting every Linux workstation at his university lab ready, so that Claude's shell commands are confined. He knows that on those machines, with `sandbox.enabled` and `sandbox.failIfUnavailable` set to `true`, Claude Code exits at startup if `bubblewrap` or `socat` is missing. Now some researchers want to run sessions on infrastructure Anthropic hosts, and he assumes the same safeguard follows them.

He shouldn't rely on that. In an Anthropic-hosted environment, Claude Code can start with Bash sandboxing dependencies missing. When that happens, it runs commands unsandboxed, outside the file, host, and credential limits of the lab's policy.

Bash sandboxing is the operating-system restriction on where Claude's shell commands write and which servers they reach. When planning the rollout, Tomás should count Anthropic-hosted sessions among the cases where commands can run without it.